The `/resume` list in Claude Desktop on Amazon Bedrock offers a Claude Code session saved on an SSH host only if the whole session ran on Amazon Bedrock. Claude Desktop leaves out two kinds of session: one that holds a reply from another provider, and one that was ever opened under a Claude sign-in. Having the device and host on Bedrock isn't enough if the session's own history fails this check.